**Q: Upgrading an MCP tunnel (Claude Enterprise). Where do version numbers and digests come from? Registry OK?**

Skip the registry. Anthropic lists MCP tunnel releases with their versions and digests, and that list is where you take the chart version and the three digests for an install or upgrade. Older signed releases also pass the signature check, so a valid signature on something you found in the registry doesn't show that it's the release you meant to run. Each digest starts with `sha256:`. Put the listed version and digests in place of the placeholders in each upgrade command, and change no file until the release passes verification. If the signing identity changes, the releases page also gives the new value for `--certificate-identity-regexp`.